Before a first call with a new account, a salesperson needs to know what has changed there and where they fit. That preparation can be delegated to Claude, which returns both points in a brief that runs one page. In Claude Cowork, Anthropic's product for handing off multi-step work, this example task is called account research, and it works for any account.